When a Claude API request that includes a stored file ID starts failing, one thing to check is whether the file's lifetime has run out. Messages that reference an expired Files API file fail. A Java application can read the expiry from `expiresAt()` on the file's `FileMetadata`, which returns an `Optional` that is empty when the file has no expiry. The lifetime itself was chosen at upload through `expiresInSeconds`, between 3,600 and 7,776,000 seconds, and cannot be extended. File expiry should not be read as guaranteed deletion.